**Troubleshooting: an external key update in the Claude API does not go through**

This entry covers Update External Key (`POST /v1/organizations/external_keys/{external_key_id}`), the beta Claude API endpoint that edits an organization's CMEK (customer-managed encryption key) config.

**Start with the error code.** Look at `error.details.error_code` in the response body. The endpoint lists two codes:

| `error_code` | HTTP status |
|---|---|
| `external_key_in_workspace_policy` | 400 |
| `sandbox_egress_restricted` | 403 |

The general HTTP errors that any method can return are also possible, so a failure may carry neither code.

**Does the body include `geo` or `provider_config`?** Check whether a workspace references the config. After any workspace does, neither field can be changed. The provider fields are effectively immutable from that point because existing encrypted data depends on the config for decryption, so retrying the same change does not help. If the goal was only a new label, drop both fields from the body; `display_name` is always editable.

**Is the `geo` value supported?** This field sets the data residency geo, and `"us"` is the only supported value. The parameter is optional and its type also allows null. Any other geo string falls outside what the endpoint accepts.

**Is `display_name` within its limits?** The human-friendly name has to be a string with a minimum length of 1 and a maximum of 255, or null. Look for an empty string, which an unset shell variable can produce, or for a generated name that runs past 255 characters.

A rename body that passes all of these checks looks like this:

```json
{"display_name": "prod-us-key"}
```